**Q: I have an admin key from the Claude Console, so I expected to list roles and groups through the Compliance API. Instead I get a 403. Isn't admin the highest level?**

That key type can't read organization metadata. The Compliance API's organizations, roles, groups, effective-settings, and Security posture endpoints accept `read:compliance_org_data` or `read:org_audit`. With neither scope, they return a 403 `permission_error`.

A Console Admin API key (`sk-ant-admin01-...`) created on the Admin keys page in the Claude Console cannot hold `read:compliance_org_data`. Create a new Compliance Access Key (`sk-ant-api01-...`) with `read:compliance_org_data` selected. The same fix applies to a Compliance Access Key created without that scope, since its scopes are immutable. A standalone Claude Console organization, one with no parent organization, cannot create a Compliance Access Key.